**Any downside to "all required, nullable when absent"?**

*I'm converting optional fields in our Claude structured outputs schemas to required-but-nullable. We run `claude-opus-5-6` and `claude-sonnet-5-5`. Gotchas?*

The pattern is good practice on any model for avoiding lost values: make each property required, and allow `null` where the input might lack a value.

```json
{
  "type": "object",
  "properties": {
    "subtitle": { "type": ["string", "null"] }
  },
  "required": ["subtitle"],
  "additionalProperties": false
}
```

One cost applies on Claude 5.5 and earlier models, which includes `claude-sonnet-5-5`: properties that allow `null` count toward the limit on union types. Allow `null` only on fields that can really be absent.